`scopeID` and `betas` are the two named arguments given to `$client->beta->files->list()` when listing the files of a Managed Agents session with the Claude PHP SDK. The value of `scopeID` is the session ID, such as `sesn_abc123`. The `betas` array carries the beta identifier `managed-agents-2026-04-01`. The listed files are then available in the result's `->data` array.

```php
$files = $client->beta->files->list(
    scopeID: 'sesn_abc123',
    betas: ['managed-agents-2026-04-01'],
);
```